The Billing tag of the Zoom Commerce API contains three operations, all GET, according to the Zoom plugin's Commerce reference (anthropics/knowledge-work-plugins).

```
GET /commerce/billing_documents
GET /commerce/billing_documents/{documentNumber}/document
GET /commerce/invoices/{invoiceNumber}
```

In that order, `getAllBillingDocs` gets all billing documents for a distributor or reseller, `downloadBillingDoc` gets the PDF document for a billing document ID, and `getInvoiceDetail` gets detailed information about a specific invoice for a distributor or reseller.